A doctoral student has just received his first dataset measuring gene activity in individual cells. He needs to check its quality first, and later he hopes to apply deep learning models to it.

Two analysis skills in Anthropic's bio-research plugin (repository anthropics/knowledge-work-plugins) match these two stages. The Single-Cell RNA QC skill performs quality control for scRNA-seq (single-cell RNA sequencing) data with MAD-based filtering. The scvi-tools skill provides deep learning for single-cell omics, including scVI, scANVI, totalVI and PeakVI, among others.

Both appear in the table of skills that the plugin's `start` skill tells Claude to present during orientation. For the quality step, `start` even suggests wording the student can use: "Run QC on my single-cell data". The scvi-tools skill is the one suited to the modeling work he has in mind afterward.